**We run two unrelated accounts and shuffle Claude Haiku 5.5 conversations between them. Will requests start failing because of the thinking blocks?**

The drop won't fail them, but the reasoning won't carry over. Claude Haiku 5.5 is one of six models with preserved thinking whose thinking blocks are bound to an account. The others are Claude Fable 5.2, Claude Mythos 5.2, Claude Opus 5.6, Claude Sonnet 5.6 and Claude Sonnet 5.5. Their blocks work only in the account that produced them or in a linked one. In any other account, the Claude API drops those blocks and doesn't bill them. What counts as your account depends on the platform, so check how yours defines it.